**Q: Tell me if I've understood the riv2025-long-horizon-coding-agent-demo correctly: the agent's commits get pushed automatically by a Git hook, and the preview link shows up on the GitHub issue?**

That is correct. The harness that runs the agent is a serverless event-driven pipeline. A GitHub issue approved with a 🚀 reaction passes through two GitHub Actions workflows, `issue-poller.yml` and then `agent-builder.yml`, and reaches a Docker container on AWS Bedrock AgentCore.

Inside the container, a Git post-commit hook auto-pushes the agent's work to the `agent-runtime` branch on GitHub. The `deploy-preview.yml` workflow then deploys it to S3 + CloudFront, and the live preview URL is posted to the issue. The repository was built for AWS re:Invent 2025 and is archived.